A sales enablement specialist finds that the pricing sheet has vanished from her team's Claude project, though the project itself is still there. She wants to know who removed it.

The administrator can check Claude's Compliance API feed, where `claude_project_document_deleted` records that a document was deleted from a Claude project:

```
GET /v1/compliance/activities?activity_types[]=claude_project_document_deleted
```

Each activity includes `claude_project_document_id`, the tagged ID of the deleted document, and `claude_project_id`, the tagged ID of the project it was deleted from. The `actor` field shows who acted.

Searching by the sheet's name will not work. The activity's `filename` field is deprecated and no longer populated, and the name cannot be looked up once the document is deleted. The administrator has to match on the project and document IDs.